**Territory review deck request in a Claude project**

A territory review request, sent in a Claude project that holds your files and instructions, names the meeting and audience, the format and the sources. One example asks for nine slides a manager can edit, at most one chart per slide, and titles that state each slide's point. It draws on Salesforce open-pipeline, closed-won and closed-lost reports, plus last quarter's deck and the stage definitions in the project. The request also asks Claude for the report name and pull date in every footer, assumptions on the last slide, and on-slide notes where a figure is missing or a deal changed forecast category.